**Q: I added an advisor to my Managed Agents setup. Will the main model actually call it?**

Possibly almost never. Configuring an advisor, a second model that the working model can consult, doesn't ensure any consultation happens. In Anthropic's Chartography chart-reading runs on Claude Managed Agents, Claude Opus 5.5 at `low` effort had Claude Fable 5.1 as its advisor and consulted it on just 1 task out of 300. Its three runs with the advisor configured scored 59, 63 and 63, while three runs without one scored 70, 68 and 68. The rate differed sharply for another model: Claude Opus 5 at low effort consulted a Claude Fable 5.1 advisor on 88% of tasks.